**Q: Writing my first schema for the clinical-note-extract skill (anthropics/healthcare). I assume every field needs a type like string or int?**

No. The schema has no `type` enum. Each variable gets one entry with up to three keys: `desc`, which is required, and `finding` and `check`, which are both optional. The description says what to look for, and the value comes back as whatever primitive the note stated: a string, a number or null. This entry from the skill's example uses all three keys:

```json
"primary_dx":  { "desc": "primary diagnosis as the clinician stated it",
                 "finding": true,
                 "check": {"kind": "terminology", "via": "icd10cm"} }
```

Those three keys are the whole contract for a variable.